# How to share, update and unshare a chat in Claude

Every chat with Claude starts out private, and it stays that way by default. Sharing works by creating a snapshot, a copy of the conversation as it stands at that moment, which other people open through a direct link.

**Create the link**

1. Open the chat and click "Share" in the upper right corner. If that button isn't showing, click the three-dot menu "···" next to the chat's title and select "Share session" or "Share chat."
2. In the pop out, click "Copy link" to copy a shareable link.

Public links aren't available on Team and Enterprise plans, where sharing is limited by default to members of the same organization.

**Bring the snapshot up to date**

The snapshot holds all the messages sent before you shared, along with any artifacts Claude made in that part of the conversation. If you keep chatting, the newer messages remain private. To add them, open the share dialog again and click "Update shared chat."

**Turn the link off**

1. Click "Share" in the upper right corner again, or use the "···" menu beside the title and pick "Share session" or "Share chat."
2. Click the visibility dropdown.
3. Switch the chat from "Public" to "Private." This disables the direct link.

All three tasks begin in the same share dialog, so the "···" route works for each of them when the "Share" button is out of view.